**Claude never sees my compiler errors, and one build hung for an hour. What is my bash handler missing?**

*I capture standard output from each command and send it back through the Claude API. Everything runs under my own user account.*

Several things are missing. For a `{"command": "<string>"}` input, a bash tool (`bash_20250124`) handler returns stdout and stderr combined in the `tool_result`, so anything the compiler writes to stderr reaches Claude as well.

The command is also untrusted model output, which calls for these protections:

- Run it in an isolated environment: a container, a VM or a restricted user account.
- Set timeouts and resource limits, which would have ended the hung build.
- Log every command.
- Allowlist the permitted executables and reject shell operators (`&&`, `|`, `;`, `` ` ``, `$()`).